**Questions and answers: research and citations in `/oss-review`**

These answers describe the `/oss-review` license compliance skill in the ip-legal plugin of Anthropic's claude-for-legal repository.

*What happens when legal research comes back thin?*
The skill's "No silent supplement" rule applies. If the configured legal research tool returns few or no results for a rule the memo needs, Claude is to report what was found and stop. It is not to fill the gap from web search or model knowledge without asking.

*What choices does the user then get?*
Four: broaden the search query, try a different research tool, search the web with results tagged `[web search — verify]`, or flag the point as unverified and stop. Web results should be checked against a primary source before anyone relies on them. A lawyer decides whether to accept lower-confidence sources.

*How are citations labeled?*
- `[OSI]`, `[SPDX]`, `[FSF]`, `[SFC/SFLC]`, `[Westlaw]`, or the MCP tool name for citations retrieved from a connector
- `[web search — verify]` for web-search citations
- `[model knowledge — verify]` for citations recalled from training data
- `[user provided]` for license text read directly from the repo

Citations tagged `verify` carry higher fabrication risk, and the skill says never to strip or collapse the tags.

*Which legal points does the memo treat as varying by jurisdiction?*
Its jurisdiction note says enforceability of open source licenses varies. AGPL's network trigger has not been broadly tested in court, GPL-3.0's patent clause reads differently under US and EU patent law, and dedications to the public domain are not universally recognized. The memo should state the governing-law choice for any downstream distribution and flag jurisdictions that the practice profile marks as escalate.